**Files whose edits can weaken later reviews**

Some changes affect more than the code in them, because they alter how future pull requests get reviewed. Claude Approvals ships with a built-in list of such files. It includes any file called `CODEOWNERS`, the root-level `REVIEW.md`, each policy file such as `.claude/approvals.yml`, and all contents of `.claude/classifiers/`. On the Git side it includes symlinks, submodule pointers, `.gitattributes`, and `.gitmodules`. Approvals calls a file on this list a protected file.